A smart report, available on Claude Enterprise plans, is produced by Claude in four steps once its scope has been chosen. Claude reads a sample of the transcripts that fall within that scope. It sorts them into workstreams and into types of outputs. It attaches spend to each of those groups. Finally, it writes up what it found.